**Does AI for Science unlock unreleased Claude models?**

It doesn't. Anthropic's AI for Science Program, which grants free API credits to scientific researchers, covers only the standard Claude model suite. Non-standard, non-public and experimental models are not available through it, a limit Anthropic attributes to keeping a free, high-volume program sustainable. Access to non-standard or nonpublic models is reserved for a very limited number of pre-deployment testing partnerships, and those partnerships are separate from AI for Science. Anthropic says it keeps evaluating its offerings and may consider extending access to additional models in the future.